Plan mode in a local Code session of Claude Desktop uses Claude Code's `plans` folder, which isn't among the folders an organization lists for sessions. As of v6.28899.2, released 2026-11-19, that folder became an exception: reading plans from it is permitted, and writing plans to it is permitted while in Plan mode. The setting that was adjusted to make Plan mode work is `allowedWorkspaceFolders`.